**A user keeps returning to their old seat tier**

An owner in Claude for Government moves someone to a new seat tier on the **Users** page, and the person ends up on the earlier tier again. The fix comes before the manual change: either edit the user's directory group membership or edit which tier the group points to. The cause is a mapping from one of the user's directory groups to another seat tier, which restores that tier.